**Catalog of example tasks for Claude in Chrome**

Anthropic illustrates Claude in Chrome, its extension that acts in the user's browser, with six example tasks. They fall into two groups.

**Gathering and preparing**

- *Analytics:* Claude navigates a dashboard, extracts the needed numbers and compiles a summary.
- *Calendar:* Claude reads the calendar, draws context from email threads, flags meetings that need preparation and books rooms that are missing.
- *Competitors:* Claude collects pricing, features and positioning from competitor sites, and Claude Cowork compiles them into a PowerPoint comparison deck.

**Changing data after the user approves**

- *Google Drive:* Claude sorts files into a folder structure and flags duplicates and old files for review, and the user approves the changes.
- *Salesforce:* Claude matches calendar attendees to contacts and drafts an activity log for each call. The user adds notes and approves before anything is created.
- *Inbox:* Claude identifies marketing emails, newsletters and automated notifications and lists them for review before bulk deletion.

Beyond these six, the extension works with Claude Code, linking development workflows to Chrome for testing and iteration. It can also run tasks in the background while the user focuses elsewhere.

Certain steps are designed to wait for a person: purchases, financial actions and other one-way doors. Anthropic recommends reviewing carefully the prompts Claude shows before financial, personal or work-critical actions. It also advises pausing if Claude acts unexpectedly, since some sites hide instructions that override the user's even though classifiers provide a defense, and reporting issues through the feedback options so it can catch attacks it hasn't seen.